During integration testing, Mei-Ling notices that her Model Context Protocol (MCP) client supports an optional add-on that a partner's server has never heard of. Her code sends the add-on's behavior anyway, and the results are unpredictable. She wants to know whose job it is to handle the mismatch.

The graceful degradation rule in SEP-2133, the MCP extensions proposal created 2025-01-21, assigns it to the party that supports the extension, which here is her client. That party MUST do one of two things: revert to core protocol behavior, or, if the extension is mandatory, reject the request with an appropriate error. The rule applies the same way when the server has the extension and the client lacks it.

Extensions SHOULD document their expected fallback behavior, so Mei-Ling can look there for what reverting means. The current MCP specification, rather than this historical proposal, holds the authoritative requirements.